A crossword-construction helper uses two Claude models in one conversation and has a function that prepares a separate, tidied transcript for each. The developer assumed every model wanted its own version of the history.

With preserved thinking, the rule is simpler: send every model the same `messages`. Switching the `model` field alone never fails the prefix check, which verifies that the conversation before a replayed thinking block is unchanged. Tailoring the transcript per model, on the other hand, introduces real edits.

One exception applies. If a model rejects `role: "system"` messages inside the conversation, leave those messages out of requests to that model. Everything else, thinking blocks included, goes out identically. A model that cannot read a given thinking block has it dropped by the API's model check, so the app has no need to remove it.